A teaching coordinator named Hana has lost track of the shared drawing boards her department keeps in Zoom. She wants to see which ones she can reach and then open a particular one, without changing anything.

Two tools on the Zoom Whiteboard MCP server fit that job. `list_whiteboards` lists the whiteboards accessible to the current user or admin context, which answers her first question. `get_a_whiteboard` retrieves a single whiteboard by its `whiteboard_id`, so Hana needs that identifier for the board she wants to open.

These two are the tools covered by the read workflow in the Whiteboard MCP guide of the Zoom plugin, a partner-built Claude plugin in Anthropic's knowledge-work-plugins repository. The server's other six tools create or update whiteboards, and the guide marks those with a warning to validate the request schema before use.